**Q: Which Daloopa skill in Claude values a company from its future cash flows? And can I see how the answer shifts when assumptions change?**

That is the `dcf` skill, and its description covers both needs. The Daloopa plugin's listing in the Claude marketplace describes it as "Discounted cash flow valuation with sensitivity analysis."

Discounted cash flow (DCF) valuation estimates what a business is worth by converting projected future cash flows into a present value. Sensitivity analysis shows how that estimate moves when the input assumptions are varied. Among the six skills in the Daloopa plugin, `comps` also mentions valuation, but it takes a different route: trading comparables analysis with peer multiples and implied valuation.